**Kinds of content block delta in a Claude API stream**

*Q: First time reading a raw stream from Claude. I figured every incremental update was just more text, but some look like pieces of JSON. What am I seeing?*

Those are a second kind of delta, meaning an incremental update to a content block. The evaluation set in the Claude Cookbook's Retrieval Augmented Generation guide (July 2, 2024) describes two types in Claude API streaming. A text delta carries a text string. An input JSON delta has a `partial_json` field, which holds part of the JSON object that forms a tool's input. Your JSON-looking pieces are input JSON deltas. Since each holds only a portion of the object, collect them and parse the result once the `content_block_stop` event arrives.